After months with Claude Code, a data engineer realizes that his only quality test is whether things seem to run. He accepts diffs, reuses a custom command and trusts a setup he wrote long ago.

Anthropic's curriculum for Claude Code offers Discernment checks, steps for evaluating what Claude gives back, at three levels.

For single runs (the Basic level), he asks Claude what it assumed before he accepts the diff. For repeatable capabilities built with Skills, slash commands or MCPs (the Middle level), he tests the capability on a case it might get wrong, such as an awkward input for his custom command. For configuration that shapes every session in the repo, meaning CLAUDE.md, hooks and subagents (the Lasting level), he audits that configuration to see whether Claude is using it the way he expects.